After a break, a Claude Code user may want to know whether the cached prefix has outlived its cache lifetime. The `Prompt cache (main)` line in `/usage`, which requires v2.1.251 or later, answers with a warm or cold status and the TTL that applies. Warm means the prefix is still inside its lifetime, and a cold status comes with the session's idle time. If none of the responses has reported cache tokens, the text `no prompt caching reported by the API` closes the line in place of that status.